**Worked example: a mixed social and email campaign in the canva-creator skill**

The gotchas file for the canva-creator skill, part of Anthropic's small-business plugin, uses a calendar of 6 social rows and 2 email rows to show how Claude should handle a mixed campaign.

**Build the calendar.** The calendar includes a Path column that decides where each row goes. Six rows are tagged "Canva (social)" and two are tagged "Text-only (no Canva)".

**Get approval.** Checkpoint 1 is calendar approval. The skill tells Claude to present the calendar table and wait for an explicit "looks good" before any Canva API call, including `POST /autofills`. The calendar is the cheapest place to catch wrong dates, wrong channels or a change of theme. In the file's bad example, designs for 12 posts are already made when the owner says: "Oh wait, I didn't want any posts the week of the 15th, I'm traveling."

**State a budget.** Before generating, Claude is to give a pre-flight estimate of API use. The file's sample wording, written for a separate 8-row campaign, is:

```
Pre-flight: "8 Canva rows × 3 candidates = 24 designs, ~120 API calls.
Proceed at default 3 candidates per row?"
```

Without such a budget, the owner can hit quota mid-campaign with no clear recovery path.

**Generate.** In the mixed-calendar example, exactly 6 Canva designs are made. The email rows are not passed to any Canva endpoint.

**Write and stage.** Claude drafts 6 social captions and 2 full emails, each with subject, preheader and body in plain text. The 6 social posts are staged in HubSpot, and the 2 emails appear inline for the owner to copy into their email tool.